**Why does my self-improving Text to SQL function sometimes hand back `None`?**

*I copied the retry loop from the Claude Cookbook into my Python notebook. Usually I get SQL and a table, but now and then my print code shows `None`. Bug?*

That is intended behavior. In the Claude Cookbook guide "Text to SQL with Claude" (published September 23, 2024), the Python function `generate_prompt_with_self_improvement(query, max_attempts=3)` asks Claude for SQL, runs it, and retries after errors. It returns the SQL and its result on success, and `None, None` when every attempt fails. The caller unpacks both values and tests `final_sql` before printing anything:

```python
final_sql, result = generate_prompt_with_self_improvement(user_query)
if final_sql:
    print("\nFinal SQL query:")
    print(final_sql)
    print("\nQuery result:")
    display(result)
else:
    print("Failed to generate a valid SQL query.")
```

Here `user_query` is the natural language question, and `display` comes from `IPython.display`.